**Request trace: what a support application calls when a new user arrives**

Follow one sign-up through an application that runs Claude Managed Agents on Claude Platform on AWS. Each HTTP request needs the AWS IAM action mapped to its route, and each action name below carries the prefix `aws-external-anthropic:` in a policy.

1. The application creates a user profile with `POST /v1/user_profiles`. The action is `CreateUserProfile`.
2. It requests an enrollment URL with `POST /v1/user_profiles/{id}/enrollment_url`. Neither the create action nor the update action for profiles covers this route. It has its own action, `CreateUserProfileEnrollmentUrl`, which CloudTrail records as a Data event.
3. It corrects the profile with `POST /v1/user_profiles/{id}`. The method is `POST`, yet the route carries an ID, so the action is `UpdateUserProfile`. Agents, workspaces and external keys follow the same pattern with `UpdateAgent`, `UpdateWorkspace` and `UpdateKey`.
4. It finds the agent to run. `GET /v1/agents` needs `ListAgents`, while `GET /v1/agents/{id}` and `GET /v1/agents/{id}/versions` both need `GetAgent`.
5. It starts a session with `POST /v1/sessions` under `CreateSession`, and later modifies it with `POST /v1/sessions/{id}` under `UpdateSession`.
6. It checks on the work. `GET /v1/sessions/{id}` needs `GetSession` and `GET /v1/sessions` needs `ListSessions`. CloudTrail classifies these reads, like the agent reads in step 4, as Data events.
7. It closes out the session. `POST /v1/sessions/{id}/archive` needs `ArchiveSession`, and `DELETE /v1/sessions/{id}` needs `DeleteSession`.

An application that only archives finished sessions can leave `DeleteSession` out of its policy, because the two operations are authorized separately. If any of these requests sends the `anthropic-beta` header, the same action authorizes it.